Suppose that in March 2027 a developer at a car-rental platform investigates a failed signature check on the Access Transparency log. The output lists an additional key hash beside the familiar ECDSA one, and the newcomer looks like the obvious culprit.

The extra hash is expected if it matches the ML-DSA-65 key in Anthropic's published key fingerprints. Checkpoints of the Access Transparency transparency log (beta), the signed statements committing to its entries, also carry that key's hash when signed from February 5, 2027. `axt-verify`, Anthropic's open-source verifier, prints the hash of every signature on the served checkpoint when a signature fails, so this one appears too.

That hash never explains the failure unless the installed release has the ML-DSA-65 key built in. Otherwise the developer compares the ECDSA key signing on the run date with the ECDSA key that `axt-verify` prints as trusted.